**How to interpret an EFS source identity found in CloudTrail**

When Anthropic assumes the transcripts role or the review role of a customer-held S3 bucket for Enterprise Frontier Safeguards (EFS), the session carries a source identity that names its job. CloudTrail records that value, so a customer can work out what the session was allowed to do.

**Step 1. Find the role.** Each of the two trust policies allows `sts:SetSourceIdentity` only with its own three identities. Values that begin with `anthropic-efs-transcripts` belong to `anthropic-efs-${RoleDigest}-transcripts`, and values that begin with `anthropic-efs-review` belong to `anthropic-efs-${RoleDigest}-review`.

**Step 2. Recall what the caller had to present.** `sts:AssumeRole` on either role needs an `sts:ExternalId` of `anthropic-efs:${OrganizationId}:${UserProfileId}`. With no user profile ID, the value is `anthropic-efs:${OrganizationId}`.

**Step 3. Translate the identity into S3 permissions.**

- `anthropic-efs-transcripts`: the session could put objects under `transcripts/*`.
- `anthropic-efs-transcripts-removal`: it could list versions under `transcripts/*` and delete them permanently.
- `anthropic-efs-transcripts-check`: it could write, list and remove a probe inside `transcripts/test-setup/*`, and nowhere else.
- `anthropic-efs-review-removal`: it held exactly two S3 actions, `s3:ListBucketVersions` and `s3:DeleteObjectVersion`, on `review-cases/*`, `review-summaries/*` and `review-notices/*`. No other review identity can delete.
- `anthropic-efs-review-cases` or `anthropic-efs-review-responses`: it could write, read and list cases, read and list responses, and write summaries and notices.

**Step 4. Avoid over-reading the last two names.** A session labeled `anthropic-efs-review-responses` is not limited to responses by policy. Both labels carry identical grants, because those statements test `aws:SourceIdentity` with `StringNotEquals` against `anthropic-efs-review-removal` and admit either of the other two identities.